**Q: Our team just added @Claude to Slack, and someone mentioned an oncall plugin. What does it actually take care of?**

That is claude-tag-oncall, a plugin in Anthropic's claude-tag-plugins GitHub repository. It gives Claude Tag (@Claude in Slack) a set of oncall skills, and you set it up once per team. After that setup, five things happen. New incident channels start with your team's context already in place. Alert feeds get sorted into signal and noise. Alerts and incidents get investigated, and fixed where possible. Customer problems that someone reports get run to closure. Finally, the rotation handoff, where one oncall person passes duty to the next, runs by itself.